**Q: Our REVIEW.md has grown long. If Code Review drops some of it for size, I assume we'd get no warning and have to guess. Am I right?**

Not since Claude Code 2.1.280. That release improved the Code Review check run so that it reports this situation. When instructions in REVIEW.md are cut, or left out of a review, because they exceed a size limit, the check run says so. The message names both the file and the limit. If you suspect that part of your instructions never reached a review, read the check run for that review to find the affected file and the limit it exceeded.